Before recommending anything to her department, a high school biology teacher wants to know what kinds of visuals she could make from a chat. She has a branching topic map in mind for revision, a step-by-step chart for a lab procedure, and a board for tracking student projects.

The tool list of the Vani by Zoho plugin for Claude names those formats. Tools are the individual actions that the plugin offers. By name, `createMindmap` matches her topic map, `createFlowchart` her lab procedure, and `createKanban` her project board. The plugin's tools for visual and structured content also include `createTable`, `createStack` and `createConnection`, along with `applyTextStyle` and `batchUpdateData`.

The Claude marketplace listing for Vani by Zoho gives these tools by name only. It says that a user builds a Vani workspace by describing what is needed, so the teacher would explain each visual in the chat.